**How a Claude Tag plugin list drifts from the file in your repo**

A plugin list checked into version control can fall behind the real Bundle without any API call. Someone may change the list by hand in claude.ai, which read-only mode doesn't block. Or someone connects a credential, and for certain services claude.ai responds by adding Anthropic's plugin for it. Sending the old file would remove those additions. The remedy in the Claude Tag API, a beta for Claude Enterprise organizations only, is read, merge, update: fetch with Get Bundle Plugins, fold in the newcomers, then call Update Bundle Plugins.